`param.NullStruct[anthropic.BetaManagedAgentsBudgetLimitParam]()` is the value that the Go SDK assigns to `Budget` to remove the per-run spending cap from a Claude Managed Agents (beta) scheduled deployment. It expresses `"budget": null`. Three more SDKs have a form of their own for the same removal:

- Go: `Budget: param.NullStruct[anthropic.BetaManagedAgentsBudgetLimitParam]()`
- Java: `.budget(Optional.empty())`
- PHP: `requestOptions: ['extraBodyParams' => ['budget' => null]]`
- Rust: `.budget(Nullable::Null)`

A deployment cleared this way can be given a budget again later.